**Capacity planning worksheet: 500 inspection reports through Claude**

A property company holds 500 PDF inspection reports of 12 pages each and wants a token forecast before sending them to the Claude API.

**Inputs.** Each PDF page produces text tokens and visual tokens. Text typically takes 1,500–3,000 tokens per page, depending on how dense the content is. The page's image takes 1,568 visual tokens at most.

| Line | Light text | Dense text |
| --- | --- | --- |
| Text tokens, 12 pages | 18,000 | 36,000 |
| Visual tokens, 12 pages (maximum) | 18,816 | 18,816 |
| One report | 36,816 | 54,816 |
| 500 reports | 18,408,000 | 27,408,000 |

Both columns assume that every image reaches the cap, and both leave out the prompt and the output.

**Model choice.** The visual row is the same ceiling for any Claude model. The API keeps page images inside the Standard resolution tier's limits, which is why 1,568 is the per-page maximum on all of them.

**Refinement.** Run token counting on a few real reports to estimate costs for these specific files.

**Processing plan.** At this volume, submit the reports with the Message Batches API, which handles many PDFs in one request. Any report that will be analyzed repeatedly should use prompt caching.

**File preparation.** Results are best when pages are upright, fonts are standard and text is clear and legible, so screen the reports for those qualities before the run. If a much larger file turns up, split it into chunks when needed. A request allows 600 pages, or 100 when its context window is under 1M tokens.